**Surviving a client crash while an MCP task runs**

If a client crashes or restarts in the middle of an asynchronous tool call, it can pick up polling again provided it saved the task's ID. For this reason clients SHOULD write task IDs to durable storage. Polling with `tasks/get` SHOULD then go on until one of two things happens: the task arrives at a terminal status, or the client calls `tasks/cancel`. This guidance forms part of task polling in the Model Context Protocol (MCP) Tasks Extension proposal SEP-2663 (created 2026-04-27, Final), which does not include later changes to the protocol.